**Q: Authorization in MCP sits alongside tools and resources in the JSON-RPC part, doesn't it? I can't find it there.**

You're looking in the wrong layer. In the Model Context Protocol (MCP), authorization belongs to the transport layer, which defines the communication mechanisms and channels that enable data exchange between MCP clients and MCP servers.

The transport layer includes three things worth remembering: transport-specific connection establishment, message framing and authorization. The JSON-RPC based part you were searching is the data layer, which covers capability and version discovery and primitives such as tools, resources, prompts and notifications. Conceptually the transport layer is the outer of MCP's two layers. STDIO and Streamable HTTP are the transports that MCP supports.